MCP servers connect Claude Code to the tools you already use. With them, Claude can search Slack, run BigQuery, grab Sentry logs, and more. There are two ways to add an MCP server to Claude Code: run the `claude mcp add` command, or define the server in the `"mcpServers"` block of `settings.json`.